**Questions and Answers: How Aura Intelligence Runs AI with a Lean Team**

Aura Intelligence is a startup that classifies and analyzes workforce data with Claude in Amazon Bedrock. These answers draw on Anthropic's case study of the company.

**Why did fine-tuning effort matter so much to Aura?**
The company had limited engineering resources and valued getting high performance from Claude without extensive fine-tuning. Setareh Lotfi, Aura's technical leader, said that an out-of-the-box solution that solves the problem without needing too many contexts and fine-tuning "was the biggest evaluation gap."

**How much engineering time did Claude save?**
The case study says Claude eliminated the four to five engineering sprints that fine-tuning previously required.

**How many people does the machine learning pipeline need?**
Aura's traditional pipeline called for multiple specialists. After the change, one engineer can manage the whole process.

**How is quality checked?**
Aura's solution enabled automated QA processes, in which AI-powered pipelines keep accuracy consistent at scale.

**Which Amazon Bedrock features supported growth?**
Prompt caching and vector search optimized Aura's technical operations. Automated scaling together with pay-per-use pricing let the company expand its multilingual content classification efficiently and maintain accuracy across languages.

**What happened to security as the system grew?**
Everything stayed within AWS infrastructure, and the case study credits this arrangement with maintaining robust security as Aura scaled its AI capabilities.